Creating a workspace and attaching a customer-owned Amazon S3 bucket can be a single Claude Admin API call. The resulting workspace is on Enterprise Frontier Safeguards (beta) regardless of whether the organization has Legacy Zero Data Retention (ZDR). Attaching at creation doesn't remove the delay, because the attach doesn't take effect right away here either. To do it, send a Create Workspace request carrying the settings you would use to attach a bucket to an existing workspace. They go in `inference_data_privacy`, spelled `InferenceDataPrivacy` in the C# and Go SDKs and `inferenceDataPrivacy` in the Java and PHP SDKs.